The name `web_search` identifies the Claude API tool that lets Claude search the web, while `web_fetch` identifies the tool that retrieves page content. Declare whichever one matches the task. They run server-side and are not mutually exclusive, so one request can carry both definitions side by side.

```json
{
  "tools": [
    { "type": "web_search_20260318", "name": "web_search" },
    { "type": "web_fetch_20260318", "name": "web_fetch" }
  ]
}
```